**Sorting brand files into a design system folder**

Each type of brand file has its own place in a design system for Claude Desktop on third-party (3P), which needs version 5.11492.0 or later. Typefaces in `.woff2`, `.woff`, `.ttf`, or `.otf` format go in `fonts/`, provided their license allows sharing. Logos, icons, and pictures go in `assets/`, where each group has its own folder. Code for interface parts such as buttons goes in `components/`, which can be skipped. Design source files, for example `.ai`, `.psd`, and `.tiff`, shouldn't be included with the assets.